MailProbe is a plugin listed in the Claude marketplace for checking email addresses. Its listing says that it verifies addresses in real time from the user's assistant, and it names what the check covers: deliverability, disposable and role addresses, and typo fixes. The listing page at claude.com/marketplace/plugins/mailprobe offers an "Add to Claude" link.